The `_wo` suffix marks a write-only argument in the Anthropic Terraform provider, such as a vault credential secret. Write-only arguments are never stored in Terraform state. Saved plans are a separate risk: a saved plan still contains any secret that is written in the configuration or passed through an ordinary variable. The provider's docs therefore say to pass secrets through variables declared with `ephemeral = true`.